Identifying the latest version of a brand document in Box comes down to searching for recently modified files. Narrowing results by content type or custom attributes is done with Box metadata search, and promising folders are those with company-wide access or those shared with the marketing or brand team. Tribe AI wrote this advice into the Box search strategy of the discover-brand skill in its Brand Voice plugin for Claude Cowork.